# Troubleshooting: a Claude Code plugin component doesn't load

These entries cover component paths, the values in a plugin's `plugin.json` manifest that point to commands, agents, skills and other components. Run `claude plugin validate`, which checks the paths under every component key, and open the **Errors** tab in `/plugin`.

**Validation rejects `commands/foo.md`.** Component paths are relative to the plugin root and need a leading `./`, so write `./commands/foo.md`. Two keys accept one more form each: `skills` takes `"."`, which denotes the plugin root just as `"./"` does, and `mcpServers` takes an `https://` bundle URL.

**`<component> path escapes plugin directory: <path>`** appears in the **Errors** tab when a path resolves outside the plugin root, and that path doesn't load. A `..` in the path is the usual cause, which `claude plugin validate` reports as `Path contains ".." which could be a path traversal attempt`. Move the file inside the plugin and update the path.

**`path not read`** on an `mcpServers` or `lspServers` file means that the path is absolute or contains `..`.

**`<component> path not found: <path>`** in the **Errors** tab means that nothing exists at that path, so it doesn't load. The matching error from `claude plugin validate` is `Path not found`.

**`Default <folder>/ folder is ignored because the manifest sets "<key>"`** is a warning shown by `claude plugin list` and `/plugin`. The plugin has a default folder such as `commands/` and also sets the manifest key that replaces it, so Claude Code loads the manifest paths and skips the folder. A key that points inside the folder, such as `"commands": ["./commands/deploy.md"]`, produces no warning.